# Worked example: two Free accounts and a sign-in that will not finish

Maya and Tomas both install Claude for Outlook, the add-in that puts Claude in Outlook, and both start signing in with Free Claude accounts. The install succeeds for each of them. The add-in is not available on the Free plan, though, so neither can complete sign-in. Among Claude plans, it comes with Pro, Max, Team, and Enterprise.

**What both see.** A page opens in the browser and they select "Connect". The page then says which plans include the add-in and links to the upgrade page. Back in Outlook, the Claude pane continues to display the sign-in code until that code expires.

**Maya has only the Free account.** She upgrades her plan, then has to sign in again from the Claude pane. She looks at the pane to choose the button:

- If the code has expired, she selects "Start over".
- If the code is still showing, she selects "Continue in browser". In new Outlook on Windows, this button is labeled "Continue in a new window".
- "Log in" is the other way to sign in again.

By the time she returns, the code has expired, so she selects "Start over".

**Tomas also belongs to his employer's organization on a Team plan.** He needs no upgrade. On the browser page he selects "Try a different account", chooses that organization, and selects "Connect" a second time. Membership in an organization on an Enterprise plan would let him do the same.